**Q: Sometimes a response starts and then just goes quiet partway through. Do I have to enable something in the TypeScript Agent SDK to catch that, or write my own detector?**

Claude Code already has a stream watchdog for this case. It aborts the API request when the response headers have arrived but the response body stops streaming, and it is on by default for all providers.

Two environment variables control it. `CLAUDE_ENABLE_STREAM_WATCHDOG` is the switch, and `CLAUDE_STREAM_IDLE_TIMEOUT_MS` is the idle time, which defaults to `300000` milliseconds. To disable the watchdog, set the switch to `0` through the `env` option of `query()`:

```typescript
import { query } from "@anthropic-ai/claude-agent-sdk";

const result = query({
  prompt: "Analyze this code",
  options: {
    env: { ...process.env, CLAUDE_ENABLE_STREAM_WATCHDOG: "0" },
  },
});
```